**`max_content_bytes` on an Anthropic telemetry destination: what counts as "content"?**

Four things count: model prompts, model responses, tool inputs and tool outputs. That is the meaning of content for `traces.max_content_bytes` in the Anthropic Terraform provider's `anthropic_telemetry_destination` data source, which describes an OpenTelemetry destination that receives exported spans. The number is the most bytes of such content that one exported span can contain, and the API shortens anything longer to this size before delivering the span. A long tool output is therefore subject to the limit just as a long prompt is. If the field is `null`, only the API's maximum applies.